Diego sells shift-planning software to independent cafés, and an investor is urging him to go after hotel chains abroad. Anthropic's Founder's Playbook, a guide to building an AI-native startup, counts expanding before you're ready among its Launch stage failure modes. It says early traction is real but specific to the early audience.

The guide warns that moving too early into a market meaningfully different from the original one introduces new user behaviors, compliance requirements, payment infrastructure and baseline expectations that the product wasn't designed around. Two risks follow. With too many new variables at once, a founder loses the ability to interpret the company's own data clearly. The founder also risks neglecting the original user base while chasing a new and unproven audience. For Diego, the points to weigh are how different hotel chains are from cafés, and whether his café customers would be neglected during the move.